**Resending an unavailable reply mode that a Claude Tag channel already stores**

A sync job that writes a Slack channel's current reply mode back to it avoids the availability error in the beta Claude Tag API for Claude Enterprise organizations, even when the mode isn't available in that channel. The `400` applies when the channel doesn't already store the mode that the request names. Two `reply_mode` types are subject to this rule: `always_awake`, in which Claude doesn't stop reading on its own, and `thread`, which starts sessions under new top-level messages.